Engineers at a surveying firm complain that figures from old jobs surface in new conversations. The IT administrator wants Claude to stop looking into a user's other sessions, for all staff.

In Claude Desktop on third-party (3P), Claude reads other chats and tasks on the device through a search or a list of tasks. To turn off both for everyone, she adds these tool names to `disabledBuiltinTools` in the configuration source that applies on the device:

```json
[
  "mcp__session_info__list_sessions",
  "mcp__session_info__read_transcript"
]
```

Either name alone turns off the search. One side effect matters before rollout: `mcp__session_info__read_transcript` also removes project chats, the conversations in which Claude starts a thread for each piece of a project's work and reads what the threads write. Teams that rely on project chats lose them under this configuration.